**How to trace why Claude is on in a Slack workspace with Terraform**

The `anthropic_beta_claude_tag_slack_workspace` data source in the Anthropic Terraform provider, a public beta, reports whether Claude is on in a connected Slack workspace and which settings level decided it.

**Step 1: read the workspace with inherited settings.** Setting `include_inherited` to `true` makes `settings` hold what applies once the organization's Slack defaults are taken into account, and makes every member of `sources` name a level.

```hcl
data "anthropic_beta_claude_tag_slack_workspace" "example" {
  find_one_by = {
    slack_workspace_id = "T0123ABCD"
  }
  include_inherited = true
}

output "enabled_source" {
  value = data.anthropic_beta_claude_tag_slack_workspace.example.sources.enabled
}
```

**Step 2: look at the members of `sources.enabled`.** There are six, all read-only, one for each possible level: `slack_workspace`, `slack_channel`, `slack_parent_channel`, `slack_grid_channel`, `slack_default` and `default`. The same six appear under `sources.environment_id`, so the method also traces where Claude's sessions run.

**Step 3: read the identifier, if the level has one.** The `slack_workspace` level of `sources.enabled` carries `slack_workspace_id`, a String starting with `slws_`. That is a different value from Slack's own `T`-prefixed identifier, which the lookup above uses and which `slack.workspace_id` returns. The `slack_channel` level carries `slack_channel_id`, starting with `slch_`, and `slack_parent_channel` carries an attribute of the same name and prefix that identifies the parent channel.

**Step 4: expect no identifier from the default levels.** Both `default` and `slack_default` have empty nested schemas under `sources.enabled` and `sources.environment_id`, so they contain no attributes to read.